**A federated connection fails in a Slack channel with no guests**

A channel can have no guests, show up in a single workspace, and still be a place where Claude can't use a federated connection. Check how the channel was created: Claude Tag treats one made at the Enterprise Grid organization level as shared across workspaces, however many workspaces display it. In such shared channels, channel-only access takes effect whether or not a guest is present. The setting behind this behavior is **Channel only**.